The measuring budget for a spreadsheet formula helper on the Claude API ran down before half the speed ideas were tested. Its developer drafts a report covering only what ran. Her colleague, who might fund another round, can't tell what is left or whether it is worth paying for.

The report of a measured latency search covers the untested ground however the search ends, whether it finished, met its target, ran down its budget or was stopped. It lists the levers not tried, the configurations not run and the combinations not crossed. A configuration is one mix of model, effort and thinking, and a combination is a set of other changes switched on together.

Each entry carries its expected size and the cost to test it. She adds those two figures for every item she skipped.